**Q: Ctrl+G editor in Claude Code says "earlier output truncated" and the top of Claude's reply is missing. Bug?**

That is intended behavior. With the global config key `externalEditorContext` set to `true` in `~/.claude.json`, Claude Code copies Claude's previous response into the external editor buffer as `#` comment lines, but it keeps only the last 50 lines of that response. When the response runs longer, the beginning is dropped and the cut is marked with this line:

```text
# … (earlier output truncated)
```

So a long answer shows its ending in the editor, while a response of 50 lines or fewer fits without a cut. The comment lines are there for reference, and Claude Code strips them when you save, sending only what you wrote below the reply marker.